Output-token prompting, meaning prompt changes intended to reduce the text Claude generates, has one reported customer result attached to it. That customer self-reported cuts of about 11% in output tokens, with quality flat or up. The figure is a practitioner report and not a benchmark measurement, so a developer should measure the effect on the app's own eval before counting on a similar outcome.